**Q: I assumed Fastmail's MCP server only lets Claude read my mail. Is that so?**

That assumption is mistaken. The Fastmail MCP server, which the Claude marketplace lists for Fastmail customers and accounts, has email tools that go beyond reading. For finding and viewing mail it offers `search_email`, `read_email`, `read_thread` and `list_folders`. It also includes `draft_email`, `archive_email` and `delete_email`. MCP is the open standard through which AI clients talk to external data and tools, and Fastmail says that Claude, when pointed at the server, acts against the user's real Fastmail account. One of Fastmail's own sample requests is "draft a reply to Sarah's email about the Q3 budget".